Where should the SDK key and secret of a Zoom Meeting SDK Electron app be held? They should stay on the server side, and the SDK JWT, the token used for authentication, should be generated on the backend rather than in the desktop app. This guidance is one of the core notes of a skill in the partner-built Zoom plugin in Anthropic's knowledge-work-plugins GitHub repository, the skill called `zoom-meeting-sdk-electron`.